**Who can put an MCP extension into a stage directory?**

Write access to a repository is enough to move a directory, which is a lower bar than the administrator access a repository rename demands. Since a Model Context Protocol (MCP) extension's stage is shown by its directory (for example `specification/stable/`), a further check covers that gap. Extension Maintainers move the specification, but the move needs sign-off from a Core Maintainer. That requirement is written into SEP-3392, the Extension Lifecycle process proposal created 2026-09-25.